A wedding planner tracks every booking, vendor call and seating change in a task tool, and she talks to Claude most days about schedules. She is tired of copying Claude's suggestions into her task lists by hand and wonders whether Claude could work with those lists directly.

If her tool is MeisterTask, the Claude marketplace on claude.com has an entry for it at claude.com/marketplace/plugins/meistertask. The listing sums up the integration in one line: "Create, search, and update tasks, projects, and notes." Those three actions cover what she does all day. Claude can add a new task for the florist, find the project for a June wedding, or change a note about the venue. To set it up, she uses the listing's "Add to Claude" button, which opens in a new tab.